**Q: Is there a built-in way for a Claude model to ask a stronger model when it hits a tough call? Is it generally available?**

Yes to the first part: the advisor tool. You add it to your request, and the model running the loop, called the executor, can then escalate hard decisions to a more capable advisor model. It is a beta feature.

The same strategy is available in two other places. On Claude Managed Agents, you give the session an advisor. Claude Code can also escalate hard decisions with the advisor tool.

One caution applies: the advisor can help only when the executor consults it, so measure how often that happens on your own tasks.